**`user-invocable: false` in the Claude Agent SDK**

`user-invocable: false` is a line in the frontmatter of a skill's `SKILL.md` file. In a Claude Agent SDK session, a skill marked this way loads and Claude can still use it. What changes is its visibility in the `system/init` message, the system message with subtype `init` near the start of the stream. The skill is left out of that message's `skills` array and also out of its `slash_commands` list of available commands.